On Monday, Celeste's team moved their contract-signing connector to a new server address and updated the Connectors Directory listing. By the afternoon, users said that Claude had stopped sending documents, although the storage hadn't changed.

The cause is how host approval works in file transfers for Claude connectors. Anthropic approves the file hosts that Claude sends files to or gets files from, and that approval covers the server URLs the listing had when it was approved. Adding a server URL or changing one makes the hosts show as **Paused**, and Claude stops transferring files.

To recover, Celeste opens the connector at claude.ai/directory/manage, selects the **Settings** tab, and clicks the **Request a review** button under **File hosts**. That asks Anthropic to approve the hosts for the new URL.